When a concertgoer asks a ticketing assistant to move them to seats that have just sold, the back-end function throws an exception, the whole chat crashes, and the fan has to start over. The developer's stopgap catches the exception and returns an empty string, which leaves Claude with nothing to work from.

For tools used through the Claude API, the recommended approach is to handle errors gracefully by returning an informative error message, so that Claude can adapt. The application catches the failure in its tool code and sends Claude a message that explains what happened, for example: "Seats F11 and F12 are already sold. Adjacent pairs still open: F15–F16, G3–G4."

A message like that names the cause and includes the details needed for a next step. Claude then has grounds to offer the fan the open pairs or to call the seat-change tool again with different input.